# How to prepare computers for an EDR sensor in Claude Cowork

These steps get a fleet ready to run an endpoint detection and response (EDR) sensor inside the virtual machine (VM) where Claude Cowork executes code on a user's computer.

1. **Confirm eligibility.** The integration is a beta feature for Team and Enterprise plans. It works with Claude Desktop on macOS and Windows, and with Claude Desktop connected to Amazon Bedrock, Google Cloud Vertex AI, or Microsoft Foundry.
2. **Check the Macs.** They need Claude Desktop 4.4212.0 or later.
3. **Check the Windows PCs.** They need Windows 10 or 11 and the .msix build of Claude Desktop, version 4.4212.0 or later. Hardware virtualization and the Virtual Machine Platform feature must both be turned on.
4. **Line up device management.** On macOS, use a mobile device management (MDM) tool. On Windows, use something that can set registry policy, such as Group Policy or Intune.
5. **Get your EDR vendor's setup guidance and follow it.** Every vendor supplies its own files and instructions.
6. **Test before you deploy.** Your organization is responsible for the EDR software, and that responsibility includes testing ahead of deployment.
7. **Plan to test again.** Repeat the testing after any update to Claude or to the EDR software.

The last two steps come from the integration's terms. Anthropic is not responsible for claims that arise from a failure to test, and your organization is responsible for claims arising from the EDR software, as described in your agreement with Anthropic.